Which workspace sent a message, and when did Anthropic record it? In Enterprise Frontier Safeguards (beta), the message's Transcript, its readable copy within a Safety Case, answers both. The recording time is in `request_time`. The sending organization is in `organization_uuid`, the origin in `source`, the message ID in `id` and the format version in `schema_version`. For the workspace you get a UUID in place of the `wrkspc_` identifier, or `null` for a message that names no workspace, and the field to read is `workspace_uuid`.